**Q: Minimum browser versions for the Zoom Video SDK UI Toolkit? One of our testers is on Safari 14.0.**

Safari 14.0 falls below the listed minimum, which is 14.1. According to the `ui-toolkit/web` skill in the Zoom plugin of the anthropics/knowledge-work-plugins repository, the toolkit supports four browsers at these versions:

| Browser | Version |
|---|---|
| Chrome | 78+ |
| Firefox | 76+ |
| Safari | 14.1+ |
| Edge | 79+ |

The plus sign means that version or later, so Chrome 78, Firefox 76, Safari 14.1 and Edge 79 are the earliest releases on the list. The skill also names a modern browser with WebRTC support among the toolkit's prerequisites.